**Refusal with `recommended_model` set, but no answer from that model. Why?**

*Claude API, server-side fallback beta (`server-side-fallback-2026-07-01`). Response is a refusal. `recommended_model` names a model. What happened?*

The named model was rate limited or overloaded. Server-side fallback is the beta feature that retries a refused request on another model, and when the final response is still a refusal while `recommended_model` holds a model name, capacity on that model is the cause.

There are two remedies. You can send the request yourself, directly to the model that `recommended_model` names. Or you can raise your rate limits for that model.